**I added my `rooms` MCP server at user scope, but now the team wants it shared. How do I switch the scope in Claude Code?**

Remove the server and add it back. Claude Code fixes an MCP server's scope when you add it, so a change takes two steps: `claude mcp remove`, then `claude mcp add` with the new scope. To move `rooms` from user scope (you, in all your projects) to project scope (everyone who clones the repository), run this in the repository's root folder:

```bash
claude mcp remove rooms --scope user
claude mcp add --scope project rooms -- \
  uvx --from "mcp[cli]==2.4.0" mcp run path/to/server.py
```

The second command saves the server in `.mcp.json`, which you commit.